A wedding-planning app runs vendor-outreach agents on its own server with self-hosted Claude Managed Agents. The lead developer wrote a script that searches session logs for suspicious keywords, but it mostly produces noise and never says which agent needs attention.

Risk detection is the feature of self-hosted Claude Managed Agents built for this job. It runs checks over the sessions of the agents that the team selects and reports what it finds for each risk and each agent. Setup happens in the console on the team's own server: someone with the `admin` role selects **Risk detection**, clicks **Turn on risk detection**, unchecks any agents to leave out, and clicks **Turn on for all agents**.

The checks have a cost. They send the content of recent sessions to the team's inference provider, and those calls are billed to the team. The first check begins immediately.